**Allow, ask, and deny rules in Claude Code**

Claude Code has three kinds of permission rules. An allow rule lets Claude Code use the specified tool without manual approval. An ask rule prompts for confirmation when Claude tries to use the tool. A deny rule prevents its use. Claude Code evaluates them in a fixed order: deny, then ask, then allow. The first match in that order determines the outcome, and a more specific rule does not move ahead in the order.